**`ZoomEventHandler` (Zoom plugin example for the Zoom Video SDK for Web)**

`ZoomEventHandler` is an example class in the Zoom plugin's event-handling guide for the Zoom Video SDK for Web. Its constructor takes `client` and `stream`. Calling `init()` registers handlers for connection, participant, video, audio, share, chat, recording and device events, one setup method per group, and each handler is bound with `.bind(this)`. This excerpt shows the constructor and `init()`:

```javascript
constructor(client, stream) {
  this.client = client;
  this.stream = stream;
  this.handlers = new Map();
}

init() {
  this.setupConnectionEvents();
  this.setupParticipantEvents();
  this.setupVideoEvents();
  this.setupAudioEvents();
  this.setupShareEvents();
  this.setupChatEvents();
  this.setupRecordingEvents();
  this.setupDeviceEvents();
}
```